When a path appears under both `allowWrite` and `denyWrite`, the denial wins. That ordering is the reverse of the one for reads, where `allowRead` overrides `denyRead`. Writing is off everywhere until a location such as `/tmp` or `.` is explicitly allowed, and leaving the allow list empty grants no write access. These rules make up the allow-only pattern for writes in Anthropic Sandbox Runtime, the `srt` sandboxing tool.